# Troubleshooting: Claude announced a tool call but nothing ran (Claude API, Python)

**Symptom.** A Python application gives Claude a tool, that is, a function described in the request to the Claude API. A user asks for the time and sees only "I can help you find out the current time. Let me find that information for you". The time itself never appears.

**Explanation.** That sentence is the text block, the human-readable part of the reply that explains what Claude is doing. During tool use, an assistant message typically holds a second item beside it, the ToolUse block, which tells your code which tool to call and what parameters to use. Running the function is your application's job, so an application that only displays the text has stopped partway.

**Fix.**

1. Look through the blocks in `response.content`, where `response` is the value returned by `client.messages.create()`, and find the one whose type is "tool_use".
2. Read what it carries: the name of the function (here "get_current_datetime"), the input parameters as a dictionary, and an ID for tracking the tool call.
3. Save the whole assistant message in your `messages` history list:

```python
messages.append({
    "role": "assistant",
    "content": response.content
})
```

4. Execute the named function in your own code with those input parameters.
5. Send the tool result back to Claude.

**Related mistake.** Storing only the displayed sentence in step 3 loses the tool use block. Appending the full `response.content` retains both blocks, and keeping both is crucial for conversation context in later API calls.